**I heard an Atlassian agent made an Instagram reel by itself. What really happened?**

It happened in an internal demo of Rovo Max, the early-access, Claude-powered mode of Atlassian's Rovo Chat. As Anthropic's Atlassian case study tells it, someone gave the agent a Jira board and asked for an Instagram reel of everything the team had shipped. The agent had no Instagram access and no built-in way to make video. It read the board, followed linked context through Teamwork Graph (Atlassian's connected map of objects across a customer's apps), and pulled in Figma designs and Google Docs. It then found video-generation libraries, wrote its own script and produced a reel with the right announcements. It stopped only where it needed an Instagram account, which a human provided.